A platform team runs a pipeline that should hand each team its tools for Claude in Slack, and it sometimes has to withdraw access that a channel or workspace received earlier. Both jobs call for Bundles, Claude Tag's named sets of access, which the beta Claude Tag API (for Claude Enterprise organizations only) attaches and detaches. If that platform team already works with Terraform, managing Claude Tag with Terraform is an option.